Of the three images in the MCP tunnels quickstart's `docker-compose.yaml` (Claude Platform, research preview), only one is referenced by tag. That one belongs to the sample MCP server:

```yaml
hello-mcp:
  image: python:3.13-slim
  command: sh -c "pip install --quiet mcp && python hello_server.py"
```

The other two form the tunnel stack itself: `cloudflare/cloudflared` and `us-docker.pkg.dev/anthropic-public-registry/images/mcp-proxy`. Each of those names is followed by a digest, written with the `@sha256:` prefix, in place of a tag.